Three times this month a developer has edited the prompt of a pet-grooming salon's booking agent, just to update a hand-written line about where client notes are kept and whether the agent may change them. The line keeps drifting out of date.

With Claude Managed Agents memory stores (public beta), that line can be deleted. A memory store is a persistent collection of text documents mounted into the session container. For each attached store, a short description is injected into the system prompt automatically, covering the name, the path, the `instructions` and the access level. The agent learns that the store exists without the developer mentioning it.

Guidance belongs in the resource entry passed at session creation, shown here for the Python SDK:

```python
{
    "type": "memory_store",
    "memory_store_id": store.id,
    "access": "read_write",
    "instructions": "Client and pet notes. Check before booking.",
}
```